**Q: When is the Small Business plugin's inventory-planner skill supposed to be used?**

A: Whenever stock comes up. Requests it is meant for include "what do I need to reorder," "am I going to run out," "how much cash is sitting in the warehouse," "what is not moving," and "draft a PO for my supplier." The skill, from Anthropic's Small Business plugin, starts from the premise that stock is cash the owner already spent. Two things go wrong with it: the business runs out of the item customers came for, or it sits on a pallet of something nobody wants. According to the skill, both are visible in the sales history well before they become a problem, and that history is what it reads.